**Q: Is Docker Compose the only documented way to run the Claude Platform MCP tunnel stack? I was about to hand-write manifests for our cluster.**

There's another route: you can install the tunnel stack on a Kubernetes cluster using the Anthropic Helm chart. The tunnel stack is the part that runs inside your network and dials in with the tunnel token, and no traffic flows through a tunnel until it's running.

Docker Compose runs the stack on a single host, while Helm runs it on a cluster. Both support the programmatic-access flow (recommended, using Workload Identity Federation) and the manual flow, where you supply the token and server certificate as secrets. The Helm guide is at `platform.claude.com/docs/en/agents-and-tools/mcp-tunnels/deploy-helm`. MCP tunnels are in research preview, so request access first.